Installation settings for a plugin can make it `not_available` or limit it to a group of members, yet a plugin held by a Claude Tag Bundle can go on loading in Slack regardless. A Bundle loads plugins into Claude's sessions. To stop the plugin, remove it from every place it was added, using the Claude Tag API (beta, Claude Enterprise only) and claude.ai. A session that is already running might retain it.